**Case study: splitting one overloaded agent into web-using specialists**

A team runs a release-tracking agent on Claude Managed Agents (beta). It carries every tool and reads changelogs from three sites until its context is crowded. Narrow specialists, parallel research across sources and bulk reading kept out of the main context are the cases that multiagent sessions fit, so the team makes the agent a coordinator and lists two researchers on its roster, the set of agents it may delegate to.

The first draft gave the package researcher its own helpers. That design was dropped: a session allows one level of delegation, so a roster member must not have a `multiagent` configuration. Any helper belongs on the coordinator's roster.

Next came the `web_search` and `web_fetch` domain settings:

| Agent | `allowed_domains` | Reachable in this session |
|---|---|---|
| Coordinator | `python.org`, `pypi.org` | both domains |
| Package researcher | `pypi.org` | `pypi.org` |
| Node researcher | `nodejs.org` | nothing |

The third row follows from how the lists combine. A roster agent's web calls are bound by its own `allowed_domains` and `blocked_domains`, by those of every agent that called it, and by the coordinator's current lists. Allow-lists intersect and block-lists are combined as a union, so layering can narrow access and can never widen it.

The Node researcher's allow-list has no domain in common with the coordinator's. Its web tools would still be present, yet each call would fail with `url_not_allowed`. The team added `nodejs.org` to the coordinator's allow-list, which put both researchers' lists inside it. The same layering works in the team's favor for blocking: a domain in the coordinator's `blocked_domains` is closed to both researchers with no change to their configs.